**How does `fallbacks: "default"` choose a model?**

*I turned on server-side fallback for Claude Opus 5.6 with the default setting, expecting every refused request to go to one backup model. Is that how it works? And can I pick Opus 5.5 myself?*

There is no single backup model. Server-side fallback, a beta feature on the platforms that support it, retries refused requests on another model. With this setting:

```text
fallbacks: "default"
```

the fallback model depends on the refusal's category, the label describing what kind of request was declined. Some categories have no default fallback model at all.

You can also name fallback models yourself instead of relying on the default. For Claude Opus 5.6 requests, `claude-opus-5-5`, the ID for Claude Opus 5.5, is one you can add to that list.